# Self-test: predict the Claude Tag event

Each exercise describes a change to Claude Tag and asks what the Activity Feed shows. Assume a Claude Enterprise organization (the only kind that can use the beta Claude Tag API) with the Compliance API on. A Bundle's instructions, repository and plugin changes record `ccr_agent_proxy_profile_updated`.

**1. A code channel, one started from another channel, has only its starting model. Can `is_virtual` appear in `updated_fields` of `ccr_agent_updated` after your API request?**
Yes. That name means nobody had stored a setting or attached a Bundle earlier, and the starting model doesn't count as stored. A reply mode chosen by a person in Slack doesn't count either, even if a read returns it.

**2. An admin removes an `owner/*` repository entry. Which repositories are listed as losing write access?**
None. Compare `access_mode` with `previous_access_mode` in the `github_access_changes` item; `all` stands for `owner/*`. Additions work the same way.

**3. A change adds 130 plugins. What arrives?**
`plugin_ids_added` holds at most 100, and `plugin_ids_incomplete` is `true`. The flag is also `true` when a removed entry wasn't a valid plugin ID, or when the organization uses a customer-managed encryption key or couldn't be checked for one, in which case both lists can be empty. If the flag has no value, the event doesn't name the plugins.

**4. A credential sent through a claude.ai setup link is turned down. Which link events exist?**
`ccr_agent_proxy_provisioning_link_submitted`, then `ccr_agent_proxy_provisioning_credential_rejected`. Approval would record `ccr_agent_proxy_provisioning_link_enabled`.

**5. An `oauth2_authorization_code` credential renews automatically. Does its `id` change?**
No. The feed records `ccr_agent_proxy_credential_rotated` without a Bundle ID, as it does for a sign-in. An `mcp_oauth` sign-in differs: one credential is recorded as created and another as deleted.